**Am I right that a Claude Code slash command can run git itself and include the output, so I don't have to paste it in?**

You are. The command-development skill in Anthropic's plugin-dev plugin calls this the git operations pattern and recommends it for repository status and commit analysis:

```markdown
---
allowed-tools: Bash(git:*)
---

!`git status`
Analyze and suggest...
```

Two pieces are involved. The frontmatter line `allowed-tools: Bash(git:*)` names the Bash tool scoped to git commands. In the body, an exclamation mark followed by a command in backticks is the bash execution syntax, which embeds that command's output. The instruction that follows asks Claude to analyze the result and make suggestions.